**Crustdata in the Claude Marketplace**

Crustdata: B2B Contacts, Prospecting & Recruiting is a plugin in the Claude marketplace on claude.com. Its purpose is people search and contact enrichment, where enrichment means filling in details about a person or business that is already known. The plugin serves sales prospecting, lead generation, recruiting and candidate sourcing. Given a CRM list or a LinkedIn URL, it supplies B2B (business-to-business) contact data, company data, funding and job changes.

The marketplace listing puts the searchable pool at 1B+ profiles and 60M+ companies. Job postings, contact enrichment and job-change data come alongside that search, and a user reaches all of it by asking Claude.

Sales teams and hiring teams use the plugin differently. A sales team starts from an ideal customer profile, a description of the buyer that it wants to reach. Crustdata builds lead lists of companies and decision-makers that fit such a profile, using 150+ filters by the listing's count. Job title, seniority, industry, location, headcount, funding and technologies are among them. The plugin can also count the matches, which lets a team size its market.

A hiring team looks for individuals. Candidates can be found by title, skills, work history, education and location, and the alumni of a particular company or school can be searched as a group. Crustdata also shows movement in and out of an employer: who joined the company, who left it and where those people went.